**Can requests to `claude-mythos-preview` or a Haiku model be traced?**

They can. `claude-mythos-preview` is a supported model, together with `claude-mythos-5`, `claude-mythos-5-1` and `claude-mythos-5-2`. In the Haiku family, support covers `claude-haiku-4-5-20251001` and `claude-haiku-5-5`. A developer working with Fable has three supported choices: `claude-fable-5`, `claude-fable-5-1` and `claude-fable-5-2`. The feature that supports these nine models, producing a span for each request the SDK sends, is the Anthropic SDK's OpenTelemetry tracing.